**Q: I'm poking around the anthropics/cwc-workshops repo. What's in memory-seed/incidents under the "Ship Your First Managed Agent" workshop? Are those real outages?**

They aren't real. The folder `memory-seed/incidents` holds mock incident records for the fictional e-commerce stack that Anthropic's "Ship Your First Managed Agent" workshop is built around. One of them is `2026-02-11-INC-2101-cart-n-plus-one.md`, titled "INC-2101: cart p99 latency (2026-02-11)". It describes a made-up incident in which the cart's p99 latency (its 99th-percentile response time) was hurt by an N+1 query, meaning one database query per request turned into one query per item. The record is short. It gives the root cause, how the problem was spotted, the fix, and a follow-up task that was never completed.